How much risk a Zoom SDK upgrade carries depends on which kind of release it is. A patch release holds bug fixes, and a minor release adds features while keeping backward compatibility, but a major release can include changes that break existing code. That three-level breakdown for the Meeting SDK and Video SDK is the version policy given in the SDK Upgrade Guide, a reference file in the partner-built Zoom plugin for Claude in the knowledge-work-plugins GitHub repository.